**Plugin directory icon, banner, screenshots: does WP Repo Standard make those?**

Yes, through its assets component. WP Repo Standard, listed in the Claude marketplace, uses assets to make or refresh a WordPress plugin's directory images in the `.wordpress-org/` folder. Three kinds of image are covered: the icon, the banner and the screenshots, and the screenshots are the ones that match the captions in `readme.txt`. According to the listing, the images come from a local site and headless Chrome. Since the component refreshes as well as creates, it applies both to a plugin with no images yet and to one whose existing images need updating.